**`batchAddLocations` (Zoom Phone API)**

`batchAddLocations` is the operation ID of the Zoom Phone API call that batch-adds emergency service locations. The Phone reference in the partner-built Zoom plugin for Claude lists it under the Emergency Service Locations tag with the summary "Batch add emergency service locations". It has its own path and does not sit under `/phone/locations`, the path where locations are listed or added singly.

```
POST /phone/batch_locations
```